**Q: Can I match on the contact's email domain when checking customers against the ZDR eligibility list? Also, does a subsidiary inherit its parent's match?**

Match on the company's primary domain, and ignore personal email domains such as `gmail.com`. A contact who signed up with a personal address tells you nothing for this check against Anthropic's zero data retention (ZDR) eligibility list.

Subsidiaries don't inherit a match. Check each legal entity separately, including subsidiaries and government agencies. A match on a parent doesn't cover related entities unless Anthropic confirms it in writing. If a parent and two subsidiaries each have an agreement with you, run three checks and record a result for each.